**I've been building custom subagents in Claude Code for a while and want them to be more dependable. What should the design include?**

Three design elements make Claude Code subagents reliable: structured output formats, obstacle reporting, and limited tool access. A structured output format gives a defined shape to what the subagent returns. Obstacle reporting has the subagent report the obstacles it runs into. Limited tool access restricts which tools the subagent can use. Keep in mind how a subagent operates as you apply these: it is an isolated assistant working in its own context window, and its results reach your main conversation as a focused summary.